A `type` of `found` in `purview_sensitivity_labels` means that the accompanying `labels` array lists the Microsoft Purview sensitivity labels Anthropic found in an uploaded file, up to 16 of them. The value doesn't guarantee a full list, or even a single entry: `labels` can be incomplete, and it can be empty. The field belongs to Anthropic's Compliance API, where these labels are in beta for Claude Enterprise organizations.